"RAG and Agentic Search" is a section of the Claude Academy course "Building with the Claude API", where RAG means Retrieval Augmented Generation. Its seven lessons are Introducing Retrieval Augmented Generation, Text chunking strategies, Text embeddings, The full RAG flow, Implementing the RAG flow, BM25 lexical search, and A Multi-Index RAG pipeline. No quiz is listed for this section.